**Deciding which flagged items deserve a fix**

Mei maintains an open-source parser that was recently moved to another language. The new code is dotted with notes about deferred work, and she suspects that some need repair while others need only an explanation.

Anthropic's Claude Code Migration Kit handles this in its post-parity burndown prompt, `prompts/06-post-parity.md`. The notes are the `BUG(port)`, `TODO(port)` and `PERF(port)` markers, and the prompt has Claude classify every one of them. There are two categories: **fix now** and **document and close**. Each call comes with one line of reasoning, so Mei can read why a marker landed where it did.

For a document-and-close row, the resolution is written next to the marker, and the marker comes out in one reviewed change. Fix-now markers follow a separate path, in which each ships as its own flagged change.